**Timing of app tools in the first MCP App view**

App tools, which an MCP App view registers so that Claude can change what the app shows, reach Claude one message late for the first view in a conversation. When that first view opens, Claude receives its tools with the user's next message. A change requested in the same message that opens the app therefore finds no tools. Use two messages: first ask Claude to open the app, naming the connector, and then ask for the change.